Seven tool names in one Claude patent plugin share the prefix `application_`: `application_filewrapper`, `application_spec`, `application_citations`, `application_claim_evolution`, `application_response_arguments`, `application_document_body` and `application_precedents`. All seven belong to IP Author, which is listed in the Claude marketplace for patent search and analysis. They make up part of the 19 tools on that listing, next to others such as `search` and `examiner_compare`.